**Q: Which regions let me pin Claude on Bedrock to exactly one region, no inference profile?**

Seven of them. For Claude in Amazon Bedrock (the Messages API on `bedrock-mantle`), regions marked "In-region only" support direct single-region routing without an inference profile, the mechanism for routing across several regions in a geography. They are:

- `ap-northeast-1` (Tokyo)
- `ap-southeast-4` (Melbourne)
- `eu-north-1` (Stockholm)
- `eu-west-1` (Ireland)
- `us-east-1` (N. Virginia)
- `us-east-2` (Ohio)
- `us-west-2` (Oregon)

Despite the label, these regions also offer the global endpoint type and a geography profile. Frankfurt (`eu-central-1`), Sydney (`ap-southeast-2`) and N. California (`us-west-1`) are not marked In-region only.